**Testimonials and reviews in marketing-claims-review**

The marketing-claims-review skill, part of the product-legal plugin in Anthropic's claude-for-legal repository, treats testimonials and reviews as a fact pattern that brings an additional disclosure regime. Its position is that material connections between the speaker and the advertiser are "typically disclosable". The skill does not state a rule for how the disclosure should look. It tells Claude to research the current rules on the disclosure's form and placement.